An engineer is moving a code-migration bot from the Messages API to Managed Agents. She looks for a place in the agent definition to paste her old reasoning settings, and she hopes to log the reasoning text from each run.

Neither exists in Managed Agents. Thinking, the work Claude does on a problem before it answers, is permanently on there. Managed Agents sets the thinking configuration itself, so an agent has no `thinking` field.

To tune it, she sets effort on the agent's model. Effort changes how readily and how deeply Claude thinks.

A session does signal thinking, through a session event named `agent.thinking`. That event carries no text. Her dashboard can use it to indicate that the bot is thinking, but it gives her no reasoning to print or store.